**Motif analysis in the PeakVI reference (`atac_peakvi.md`)**

The PeakVI reference, `atac_peakvi.md`, belongs to the scvi-tools skill in Anthropic's bio-research plugin. Its motif analysis step exports the significant differentially accessible peaks from a scATAC-seq dataset so that HOMER, MEME or chromVAR can be run on them. Here `da_sig` is the filtered table of significant differential accessibility results, and `peak_bed` is a DataFrame of parsed peak coordinates with a `peak` column. The output is a tab-separated BED file with no header row.

```python
sig_peaks = da_sig.index.tolist()
peak_bed_sig = peak_bed[peak_bed['peak'].isin(sig_peaks)]
peak_bed_sig.to_csv("significant_peaks.bed", sep='\t', index=False, header=False)
```